**There's no chat box in our product. Clients upload invoices, and a backend job on AWS has Claude pull out the totals using prompts that we wrote. How should I classify that account when linking it to Anthropic?**

That account is **Customer use**. The account-use question in Anthropic's Verification Portal, which can appear for an AWS account or a Google Cloud project, turns on whether people outside your business use the product or service. Your clients do, and it makes no difference that they can't prompt the model themselves.

The other option, **Internal use**, is meant for assistants, coding help, or data analysis for you or your team. Some access levels work only with **Internal use**, and you need Anthropic support to change your answer afterward.